# Worked Example: Sending Returned Blocks Back to the Claude Messages API

A developer's application stores a conversation and sends parts of it to the Claude Messages API again. The stored data includes web search results and two `compaction` blocks, which carry `content`, a `signature` and `tool_changes`.

**Reading the search content.** The type `WebSearchToolResultBlockContent` is either a `WebSearchToolResultErrorObject` or an array of `WebSearchResultBlock`, so the developer first tests which of the two is stored. Here it is an array with one result, shown with placeholder values:

```json
{
  "type": "web_search_result",
  "encrypted_content": "...",
  "page_age": null,
  "title": "Example page",
  "url": "https://example.com/page"
}
```

**Building the input.** The input counterpart is `WebSearchToolResultBlockParamContent`, which accepts an array of `WebSearchResultBlockParam` or a `WebSearchToolRequestErrorObject`. The param block needs `type` and the strings `encrypted_content`, `title` and `url`. Its `page_age` is optional, so the developer may keep the null or drop the field.

**Choosing a compaction block.** Both stored `compaction` blocks have content. Sending the two together would return HTTP 400 with `compaction_block_ambiguous`, so the developer keeps just the one that the conversation returned last.

**Sending it unedited.** The developer considers shortening the block's text and decides against it. Text in `content` that differs from what the `signature` recorded returns `compaction_content_mismatch`. Altered `tool_changes` returns `compaction_tool_changes_mismatch`, because the field must match what came back with the block. A `signature` that fails verification returns `compaction_signature_invalid`. All three errors use HTTP status 400.